# Decision Guide: Does Your Organization Need Claude's Custom Data Retention Controls?

Custom data retention controls govern how long Claude stores an organization's conversation and project data. Three questions show whether they fit and who can act.

**Which plan is the organization on?**
The controls are a feature for Claude Enterprise plan customers. They apply to an organization's data on that plan, and they are not the way to manage data on the consumer plans (Claude Free, Pro and Max).

**Should old chats and projects stay or expire?**
If the organization wants everything to remain available, no action is needed. Data on the Enterprise plan is retained indefinitely by default, and that holds until a custom retention period is set. If the organization prefers that inactive chats and projects be removed after a set time, a custom period is the right tool. The trade-off is permanence, because data past its retention period cannot be recovered.

**Who can make the change?**
Setting custom retention periods requires the Primary Owner or Owner role. A member who holds neither role has to bring the request to someone who does.

**If the answer is yes**
The owner logs in to their Owner Enterprise plan account, sets the desired retention period, and saves the changes. The period must be 30 days or longer. The save deserves care, since any existing data that falls outside the new period is deleted immediately. An organization that has been on indefinite retention should decide on the number before the owner reaches that last step.